A research helper might want Claude to reason before it answers, point to the material behind its claims, and return a result in a defined structure. All three needs can be met when the helper calls Claude through Amazon Bedrock's `bedrock-runtime` endpoint, which serves `InvokeModel` and `Converse`. The matching feature names are thinking for the reasoning, citations for the references, and structured outputs for the shaped result, and each one is supported on that endpoint.